Not every call from an app that uses Linked billing has to opt in to the beta. The feature is offered in beta on the Claude API, and the deciding factor is whether the request sends `billing_policy`. Requests that omit it need no Linked billing header. Requests that include it must carry the beta header, whose value is `user-profiles-billing-2026-10-01`.